**Recovering a link when no default workspace was set**

A customer has approved your app in Linked billing (beta), and your back end holds a one-time code, but nobody chose the app's default workspace in the Claude Console. The code survives the failed attempt: choose a workspace and resubmit that same code before its 5 minutes run out, and it can still be exchanged for a connection to the customer's Claude organization. The refusal that you see while the workspace is missing is `unauthorized_client`.